The initiating-coverage report template, in Anthropic's financial-services repository, calls for 20-30+ charts across an equity research initiation report. It places specific emphasis on three subjects: revenue by product/segment (a stacked area chart), revenue by geography (a stacked bar chart), and financial performance trends (multiple charts). The charts are to be embedded within the text rather than grouped separately.